Jonas builds a Claude plugin for a scheduling product. A customer's admin writes to ask whether her staff could skip the sign-in page and be connected as soon as they log in to Claude.

She is describing plugin auto-connect, a beta that Anthropic announced on November 3, 2026 for eligible Team and Enterprise plans. It works only with connectors whose provider supports it, and Anthropic says people who build plugins can add that support. The requirement on Jonas's side is that his plugin's MCP server accept Claude as a trusted issuer.

With support in place, the admin opens the connector in Organization settings > Connectors, chooses Set up next to Managed authorization, and picks Claude-issued. Someone who runs the connected app then adds her organization's issuer URL as a trusted issuer, and members with a matching email connect automatically at Claude login.